**An idle Managed Agents session isn't always finished**

A Claude Managed Agents session can go idle because it needs something from the client. Leaving the stream at that moment would abandon a turn still in progress, so the loop keeps reading. The idle event's stop reason identifies this case: `stop_reason.type` is `"requires_action"`. Any other `session.status_idle`, or a `session.status_terminated`, is the point to exit. This Python helper applies to events from the SDK's beta stream:

```python
def should_break(event):
    if event.type == "session.status_terminated":
        return True
    return (
        event.type == "session.status_idle"
        and event.stop_reason.type != "requires_action"
    )
```